After asking the platform to merge the fragmented notes of a genealogy research agent, a developer opens the collection and finds every fragment exactly where it was. Did the consolidation do nothing?

In Claude Managed Agents, the notes sit in a memory store (beta), and the merging job is a dreaming session. A dreaming session never edits the store it starts from. The consolidated content lands in a new, separate output store, so the untouched original is expected. Two steps remain. First, switch the genealogy agent's sessions over to the output store. Then retire the original, either by archiving it, which makes it read-only and can't be reversed, or by deleting it, which permanently removes its memories and versions. Archiving in Python, where `store` is the original:

```python
client.beta.memory_stores.archive(store.id)
```